Suppose you want one script, written by Claude, to check the budgets of 20 employees through your tools and return only those who went over their limits. The choice of API matters for that design. The Messages API can do it on supported models with code execution tool version `code_execution_20260120` or later, while Managed Agents cannot. The feature behind this pattern is programmatic tool calling, and it is not available in Managed Agents.